Each time a sandbox picks up a session on a self-hosted Claude Managed Agents server, the session's count of Git bytes starts over from zero. From there the count grows with both uploads and downloads. If it hits the configured ceiling, the server turns away that session's next Git requests with status `403`. The ceiling comes from `git.max_session_transfer_bytes` (`CMA_GIT__MAX_SESSION_TRANSFER_BYTES`).